Priya runs regional events for a software company. She keeps hearing about marketers automating work with AI and wants a short list of first moves.

Adam Ward, a field marketer on Anthropic's marketing team, offers four in an August 24, 2026 article about the personalized weekly digest he built for sales reps with Claude Code:

1. Start small, with something you already do manually.
2. Write instructions in plain language and version each document.
3. Pilot with a small, committed group.
4. Use feedback to improve the prompt, folding in each correction as an explicit rule.

Ward says the tips come from his own experience with Claude Code. For Priya, that means choosing one repetitive chore, describing it to Claude in everyday words, trying the result with a few willing colleagues, and writing each of their corrections into the prompt.